# Worked example: totaling and capping spend after unifying Chat and Cowork

A Claude Enterprise admin turns on Chat and Cowork unified, the setting that merges Chat and Cowork, and later prepares a monthly report. The figures below are illustrative.

| Usage line | Spend |
|---|---|
| Chat | $1,200 |
| Cowork | $800 |
| Chat and Cowork unified | $3,000 |

**Totaling.** Adding only Chat and Cowork gives $2,000, which understates the result. Unified usage is reported on its own line, so the correct total is $5,000. The same rule holds for tokens and messages. Only the place where usage is filed has changed; counting and billing have not. For headcount, the admin uses the overall active users count.

**Checking detail.** The admin opens Analytics > Chat and Cowork unified, remembering that new activity can take up to two days to show up. The reporting script keeps its key, since existing keys work with the Compliance, Analytics, Cost and Usage, and Admin APIs.

**Controlling spend.** Pricing remains usage-based, and depending on the task, agentic work can consume more tokens than a quick chat. The existing controls apply. The admin can set spend limits for the organization, a group, or a member, and can give a team a pooled group budget, meaning one shared monthly amount.

**Controlling models.** The model allowlist applies to unified Claude. Efficient mode goes further by keeping unified Claude on Sonnet and Haiku models, with new sessions starting on Claude Sonnet 5.5 at low effort. It can be enabled organization-wide on the Models page or for specific custom roles, and it leaves other products unaffected.